**First time setting up a results table for a Claude hill-climb. Could you show me the header and a couple of rows?**

The `/claude-api hillclimb` status table has nine columns, and round 0 is the baseline. These sample values are illustrative:

```
| round | change (one line)   | test | train | s/turn | out toks   | tool calls      | $/run        | spend |
|-------|---------------------|------|-------|--------|------------|-----------------|--------------|-------|
| 0     | baseline            | 0.62 | 0.60  | 19.8   | 480        | 3.1             | $2.60        |  2.60 |
| 1     | when-to-search rule | 0.70 | 0.73  | 19.5   | 492 (1.0×) | 4.2 (1.4×) (up) | $2.97 (1.1×) |  9.70 |
```

From round 1 onward, out toks, tool calls and `$/run` include a ratio to the baseline value, such as `(1.4×)` for 4.2 tool calls against 3.1. Some of those cells also carry an `(up)` or `(down)` marker. The baseline row has plain values.